**Memo to a product manager: four roadmap assumptions to adjust for signing in with Claude**

The draft roadmap for our team-scheduling product leans on signing in with Claude. It is a Beta Service that can change and might not suit production use. Four lines in the draft need rework.

**"Claude becomes the only login."** Some people can't approve any sign-in request. For instance, if all of a person's memberships are Claude Enterprise organizations and one of them has verified the person's email domain, approval isn't possible. A second login method has to stay.

**"Show 'You declined' when access is refused."** The redirect error `access_denied` covers people who said no and people who were unable to approve. The copy should state that the sign-in didn't complete and point to the other login method.

**"Ask for a fresh Claude login before changing team owners."** The flow and ID token follow OpenID Connect Core 1.0, and the discovery document follows OpenID Connect Discovery 1.0, with known exceptions. One is that an app can't require a new sign-in. The other affects engineering estimates: ID tokens are signed with ES256 by default, while OpenID Connect's default is RS256. Pushed authorization requests (RFC 9126) are optional, so they needn't block launch.

**"Background sync keeps a verified badge on the email address."** A refresh, the background request that fetches new tokens, returns the account's current address when its scopes include `email`. Its ID token omits `email_verified`, and that omission is no evidence either way. We record the address and the presence of `email_verified` at every sign-in. After a refresh, an identical address keeps its earlier treatment, and a different one loses the badge because it counts as unverified.